Halfway through connecting a retail product-description generator on Azure to Claude, a developer reaches a dropdown offering two Microsoft hostnames and has to pick one.

The dropdown is the **Token issuer** selector in the Claude Console's **Connect workload** wizard, under the **Microsoft Entra** tile. The wizard sets up Workload Identity Federation, which lets a workload exchange its Entra token for a short-lived Anthropic access token. The registered issuer has to match the token's `iss` claim, so the choice follows the version Entra issues:

- For v1.0 tokens, select **v1 (sts.windows.net)**.
- For v2.0 tokens, select **v2.0 (login.microsoftonline.com)**.

The selector defaults to v1, so a workload with v2.0 tokens needs the selection changed. If the version is unknown, the developer can decode a sample token and read its `ver` claim.